Henrik, a systems administrator at a shipyard, wants to spell out the exact address that Claude Desktop calls. He has typed only a hostname into the field, assuming that the app will add the rest.

The value has to be complete. In Claude Desktop on 3P (third-party inference), the Bedrock Mantle provider uses Amazon Bedrock's Anthropic-native API surface, and its **Bedrock base URL** field is optional. When it is set, it must hold the full SDK base URL, including the `/anthropic` path:

```
https://bedrock-mantle.us-east-1.api.aws/anthropic
```

Whatever Henrik enters replaces the default endpoint, `bedrock-mantle.<region>.api.aws/anthropic`. He can either add `https://` and `/anthropic` around his hostname or clear the field and let the app use the default. The configuration key behind the field is `inferenceBedrockBaseUrl`.